**Q: Since Abency handles every brand through one connection to Claude, I assume the brands aren't kept apart. True?**

Abency says otherwise. Its listing in the Claude marketplace does describe managing all of a marketing agency's brands through a single connection, but it also states: "Cada token está limitado a tu organización, con aislamiento estricto entre marcas." Translated, each Abency token is limited to your organization, and there is strict isolation between brands. So by Abency's own account, two boundaries apply: the token is scoped to one organization, and the brands managed through the plugin are strictly isolated from each other.